Down on a pass, right on a fail: those two moves let a team with an eval cut a Claude app's cost without running every pairing of model tier and effort level. The first probe is low effort on the highest new-generation tier that is cost-plausible, and the incumbent's cost (the passing cell recorded so far) prunes what remains. Below the grid, the old model at low effort serves as the round-0 diagnostic. Above it, the frontier tier at low effort waits as an extension for use after a fail. This procedure is the staircase walk.